A self-hosted environment in Claude Code runs cloud sessions on infrastructure that your own organization operates. The sessions are executed by runners, which are processes the organization deploys on its own hosts or containers. Developers still start those sessions from claude.ai in a browser, but the work itself happens on the organization's machines. Self-hosted environments are in public beta, and they are offered on the Team and Enterprise plans.